**Q: An MCP server is misbehaving in my Claude Desktop SSH remote session, and I'd like to read its logs. Where on the remote machine does Claude Code put them?**

The location depends on the operating system of the host, which is the machine you connected to over SSH and where the Claude Code engine runs. Claude Code's MCP server logs are written to:

| Host | Path |
| - | - |
| Linux | `~/.cache/claude-cli-nodejs/` |
| macOS | `~/Library/Caches/claude-cli-nodejs/` |
| Windows | `%LOCALAPPDATA%\claude-cli-nodejs\Cache\` |

Choose the row by the host's system. If you connect from a Mac to a Linux server, look in `~/.cache/claude-cli-nodejs/` on the server, under the SSH user's home directory.